A garden-supply retailer's developer has started sketching a small internal web app, with a login form and a few buttons, so that merchandisers can define a product-description agent and launch it. The retailer already hosts its agent server.

That app would duplicate something self-hosted Claude Managed Agents includes. When you run the service yourself, your server has its own console: a webpage at the server's address. People sign in there through your identity provider, then create agents and run sessions. A session is the run in which you exchange events with an agent while it works.

The merchandisers open the server's address in a browser and sign in through the retailer's identity provider. The developer's own code and scripts take a different path to the same server, using the SDK or the `ant` CLI.